**Q: Canvas subscribe failed with reason 3 on one run and reason 5 on another. Zoom Video SDK, Windows. Meaning?**

Both point to subscription limits, according to the Windows video rendering example in the Zoom plugin's Video SDK skill (anthropics/knowledge-work-plugins). Reason 3 is HasSubscribeExceededLimit, and it means there are too many subscriptions. The example's handler for the `onVideoCanvasSubscribeFail` callback matches it as `ZoomVideoSDKSubscribeFailReason_HasSubscribeExceededLimit` and prints "Subscription limit exceeded". Reason 5 is HasSubscribeVideo1080POr720PAndOneShare, which the example's table of fail reasons describes as "Limit reached". These codes arrive as the callback's `reason` argument, of type `ZoomVideoSDKSubscribeFailReason`, along with the user whose video could not be subscribed.